A wholesale bakery's developer put everything into one long note that shift managers paste into Claude: recipe-scaling rules, the wording of the morning production summary, and a reminder to run a check before Claude uses any tool. Managers forget parts of it.

A Claude Enterprise plugin separates these by what sets each one in motion.

- **Claude decides.** A skill is instructions and files that Claude loads when a task calls for it. The recipe-scaling rules belong here.
- **The member decides.** A command is a saved prompt that someone runs by typing `/` followed by the command's name, which suits the morning summary.
- **An event decides.** A hook is an action that runs automatically when an event occurs in a session, such as before Claude uses a tool. The check goes here.

All three components can ship together in the same plugin.